**Success with nothing in the list**

A wedding speech writer marks a venue as disconnected whenever its revoke call succeeds. A developer spots one response from `https://auth.claude.com/v1/oauth/revoke` where `revoked_connection_ids` is `[]` and wonders whether the venue is really cut off.

In Linked billing (Claude Platform OAuth, beta), an empty list means the request found no connection to end. Usually the connection had ended already, or the ID wasn't recognized. The list can't separate those cases, so look up the venue's user profile, authenticating with the operator service account's access token:

```bash
curl "https://api.anthropic.com/v1/user_profiles/uprof_01HV9Z?oauth_app_id=clid_01ABcDeFgHiJkLmNoPqRsTuV" \
  -H "authorization: Bearer $ANTHROPIC_AUTH_TOKEN" \
  -H "anthropic-version: 2026-10-21" \
  -H "anthropic-beta: user-profiles-search-2026-08-30"
```

A `connection_status.type` of `disconnected` confirms that the profile's connections have ended. A value of `connected` shows that a connection to the app is still active.